**What is the `prefix` setting in `secret_store` actually for?**

It is the slice of your secret manager's names that you set aside for the server. Once a self-hosted Claude Managed Agents server has a `secret_store` section, it writes the secret of each new vault credential to the secret manager under that prefix, and its database holds just a reference to the secret. For example:

```yaml
secret_store:
  type: aws_secrets_manager
  region: us-east-1
  prefix: cma-server/prod/
```

With this block, a vault credential created afterward has its secret stored in AWS Secrets Manager under `cma-server/prod/`. Treat the value as fixed. If you change `prefix` later, the server no longer finds the secrets that it wrote before the change, and it finds them again only when the old value is restored.